**New to this, sorry! I just installed Superpowers and only have a fuzzy idea for a feature. Am I right that there's a slash command to help think it through before any code gets written?**

You're right. Skills in the Superpowers plugin for Claude Code are invoked with slash commands, and the one you want is:

```
/brainstorming
```

That command explores requirements and design before implementation. It works through what the Claude marketplace listing calls Socratic brainstorming sessions, whose purpose is to refine the requirements before coding begins. A loosely defined feature idea is the kind of starting point it suits, since pinning down what to build comes ahead of writing it.